A travel-booking platform has upgraded its Google Kubernetes Engine (GKE) cluster and cleaned up its values files, but its self-hosted Claude Managed Agents installs still use the old sandbox API. The on-call engineer needs the exact commands that change an environment over.

Step 3 of the move from Agent Sandbox `v1alpha1` to `v1beta1` does this in three commands. They delete the warm pools, upgrade the sandbox chart, and restart the dispatcher (the component that gives each session its sandbox pod) along with any egress gateway:

```bash
kubectl -n cma delete sandboxwarmpools --all
helm upgrade cma kubernetes/chart --namespace cma -f cma-values.yaml --wait
kubectl -n cma rollout restart deployment
```

She runs them from the top directory of the server's release archive. The names shown fit one environment. For every other environment she repeats the step with its own namespace, Helm release, values files, and `--set` options.